Lifecycle decisions for Agent Skills follow from four evaluation signals. Declining trigger accuracy calls for an update to the Skill's description or instructions. Coexistence conflicts, where Skills degrade one another, call for consolidating overlapping Skills or narrowing descriptions. Consistently low output quality calls for rewritten instructions or added validation steps. Failures that persist across updates mean that the organization should deprecate the Skill and stop offering it to Claude.